Among the settings that `--configure-git` writes on a Claude Code self-hosted runner is SSH-format signing for commits and tags. A shim managed by the runner sends each commit to be signed via Anthropic's signing service, using the session's own credentials. The resulting signatures are verifiable on GitHub against Anthropic's published SSH signing key. Commit signing needs git 2.34 or later: the runner checks the version at startup and exits with an error on an older git. Self-hosted environments are in public beta on Team and Enterprise plans.